**Hackathon runs Friday to Monday. Can I make a short-lived Claude key now and stretch it if we overrun?**

No, so pick the lifetime with the overrun in mind. A Developer API key's expiration is chosen when you create it on the API keys page of the Claude Console (`platform.claude.com/keys/api-keys`), and it can't be changed afterward. The presets are 3 hours, 1 day, 7 days, and 30 days, and you can also set a custom date and time. For your weekend, 7 days or a custom date a little past Monday would leave slack. If your organization has a maximum expiration policy, the Console limits presets and custom dates to that maximum. Should the key expire too early, you restore access by creating a new key.